**Q: How do I get at the actual pixel data of a participant's video in the Zoom Video SDK for Windows?**

A: Study VSDK_getRawVideo, the official sample that captures raw YUV420 frames, a format whose data sits in three planes called Y, U and V. The Zoom plugin for Claude shows its key pattern: a class implements `IZoomVideoSDKRawDataPipeDelegate` and overrides `onRawDataFrameReceived`, which receives a `YUVRawDataI420` frame.

```cpp
class VideoCapture : public IZoomVideoSDKRawDataPipeDelegate {
    void onRawDataFrameReceived(YUVRawDataI420* data) override {
        int width = data->GetStreamWidth();
        int height = data->GetStreamHeight();
        char* yBuffer = data->GetYBuffer();
        char* uBuffer = data->GetUBuffer();
        char* vBuffer = data->GetVBuffer();
        // Process frames...
    }
};
```

`GetStreamWidth()` and `GetStreamHeight()` give the size, and the three buffer getters return the planes. The sample also demonstrates resolution and rotation handling.